Fewer tickets reach the legal department, and legal teams have more room for complex negotiations, when routine inquiries get immediate attention from AI assistance; Anthropic describes the drop in ticket volume as significant. Its employees take a first pass on terms of service, contract changes and draft compliance responses, which still go to internal review, by using Claude as a preliminary legal assistant.